# Resuming conversations in the Claude Code VS Code extension

Bringing back an earlier conversation in the Claude Code extension for VS Code raises three questions: whether another process holds it, whether it finishes opening, and which permission mode it returns in.

When another Claude Code process has the conversation open, `This session is still open somewhere else` replaces the prompt box. Working in one conversation from two places can mix up its messages, so **Open here anyway** should be clicked only after the other process has ended. Exit `claude` in the terminal that is running it, or close the conversation in the other VS Code window. With nothing else open, wait about 10 minutes, since a process left from before the extension restarted usually ends in that time.

A notice containing `was not reopened` after a reload reports two consecutive failures to finish opening. A new chat opened instead, the conversation is unchanged, and **Open it anyway** makes another attempt.

Plan mode is the permission mode labeled **Plan**. Claude Code v2.1.246 or later restores it for a conversation that ended in it. In four situations, it is restored only if you switched to plan mode in extension version 2.1.335 or later:

- The extension takes the starting permission mode from `claudeCode.initialPermissionMode` or from the mode you selected in an earlier conversation.
- `claudeCode.claudeProcessWrapper` is configured.
- A deny rule removes the `ExitPlanMode` tool.
- `permissions.denyInsteadOfPrompting` is on.

If plan mode is off and you want to go on planning, set the permission mode to **Plan** before your next message.